**What closes my custom span if the Claude call throws?**

*I start a span, await an Anthropic TypeScript SDK call, and put `span.end()` on the next line. It just occurred to me that an exception would skip that line. What's the better pattern?*

Move `span.end()` into a `finally` block, which runs whether the awaited call succeeds or throws. Get a tracer from `trace.getTracer`, then do the work inside the async callback of `startActiveSpan`:

```typescript
import { trace } from "@opentelemetry/api";

const tracer = trace.getTracer("my-service");

await tracer.startActiveSpan("summarize_issues", async (span) => {
  try {
    // await the Anthropic SDK call here
  } finally {
    span.end();
  }
});
```

`"my-service"` names the tracer and `"summarize_issues"` names the span. Because the SDK call runs inside the callback, your span contains the SDK span, which in turn contains the API span.